The `deposition-prep` skill in Anthropic's claude-for-legal litigation-legal plugin assigns different questioning styles to adverse and neutral witnesses. For an adverse or hostile witness it calls for cross-examination style: closed, leading questions that take one fact at a time, with the instruction "Build the box." For a neutral third-party witness it calls for a mix, often using open questions to get the story and closed questions to pin down specifics.